AI Fluency for Scientists (beta) on Claude Academy lists three abilities that learners should have by the end of the course. The first is getting help analyzing sensitive data without sharing the data. The second is asking for answers that can be checked, with the code, assumptions and sources shown. The third is handing off a whole workflow and testing whether the result can be trusted.